**If Claude Dashboards builds a chart for me, I can see what query produced it, right?**

Yes. Every chart in a dashboard made with Claude Dashboards shows the query behind it. You start from a plain-language question, and Claude builds the dashboard from a connected data platform such as Amazon Redshift, ClickHouse, or Snowflake, with the query visible for each chart. On a dashboard of store returns, for example, a bar chart of returns by store would show its query. Anthropic described this when it announced the beta on October 8, 2026.